**Q: I ran the install command for the Claude Code Discord plugin. The bot should connect straight away in that same session, shouldn't it?**

It won't. Installing is only half of it. The install command is a Claude Code command, run inside a session that you start with `claude`:

```
/plugin install discord@claude-plugins-official
```

The plugin's MCP server, which links the Discord bot to Claude Code, does not connect unless Claude Code was launched with the channel flag. After giving the plugin your bot token, exit the current session and start a new one from your shell:

```sh
claude --channels plugin:discord@claude-plugins-official
```